spiffe-helper and token providers call for different ways of reading the claims in an Idira Secure Workload Access JWT-SVID, the identity token exchanged for Claude API access through Workload Identity Federation. spiffe-helper keeps the token in the file named by `ANTHROPIC_IDENTITY_TOKEN_FILE`, which `jq` can decode. A token provider, a function that fetches the token from the SWA Agent, requires setting `SPIFFE_ENDPOINT_SOCKET` and then fetching and decoding a JWT-SVID. Where Python can't run, send a test call and view the claims on the Authentication events tab in the Claude Console.